**I'm new to the admin side of the Claude Console. What are the steps to get Enterprise Frontier Safeguards for our own organization's use?**

Enterprise Frontier Safeguards (EFS), the beta Zero Data Retention offering for eligible organizations, takes three steps:

1. Open the Programs page in the Claude Console at platform.claude.com/settings/programs. If **Enterprise Frontier Safeguards** isn't shown, apply for it.
2. Wait for Anthropic to confirm that your organization is eligible. An Organization Admin then accepts the terms from that same Programs page.
3. Follow the EFS setup guide for your platform.

Claude Models on Google Cloud (Google managed) and Amazon Bedrock have their own routes: your Anthropic account team and AWS, respectively.